Reporting on an open reconciliation difference means recording what it is, how large it is, when it arose, how old it is and who owns it. Eight columns cover this: Item # and Description identify the entry, Amount gives its size, Date Originated and Age (Days) place it in time, Category and Status classify it, and Owner names the person. That layout is the aging report format supplied by the reconciliation skill in the finance plugin of Anthropic's knowledge-work-plugins repository.